**Q: C# MCP server. Do I hand-write the endpoint that tells clients which authorization server to use?**

No. That document is the Protected Resource Metadata (PRM), and the MCP C# SDK (`ModelContextProtocol.AspNetCore` 2.4.0 on .NET 10) serves it when you chain `AddMcp` after `AddJwtBearer` and fill in `ResourceMetadata`:

```csharp
var issuer = "https://auth.example.com";
var mcpServerUrl = "http://localhost:3000/mcp";

builder.Services.AddAuthentication(JwtBearerDefaults.AuthenticationScheme)
.AddJwtBearer(options => { /* token validation settings */ })
.AddMcp(options =>
{
    options.ResourceMetadata = new()
    {
        Resource = mcpServerUrl,
        AuthorizationServers = { issuer },
        ScopesSupported = ["mcp:tools"],
    };
});
```

`Resource` is the URL clients connect to, `AuthorizationServers` holds the issuer identifier, and `ScopesSupported` lists the scopes. With the server at `http://localhost:3000/mcp`, clients find the document at `/.well-known/oauth-protected-resource/mcp`.